Teamtailor's plugin in the Claude marketplace includes tools for jobs and for screening questions. Eight of the tools on its listing fall into this group:

```
get_job
get_job_pipeline
add_job_question
add_job_skill_or_trait
add_job_interview_kit
create_question
get_question
archive_question
```

The first two retrieve a job and its pipeline, the next three add items to a job, and the last three operate on questions.